Model allowlists in the Claude apps gateway specify which models are available to each identity provider (IdP) group using Claude Code on Google Cloud. The gateway enforces the allowlist server-side on every request. Model defaults can be used in addition to allowlists or instead of them. Anthropic reported in its October 27, 2026 article that setting a default "works really well", because most people stick to it and those who switch usually have a reason.